**JSON array or plain text for the directory contents?**

*When Claude views `/memories` through the memory tool, I was going to send back a JSON array of filenames. Is that the shape Anthropic shows?*

The documented example for the Claude API memory tool (Claude 4 and later models) uses a text string instead. The `tool_result` content opens with a header sentence, then lists one entry per line, each a size and a path separated by a tab:

```json
{
  "type": "tool_result",
  "tool_use_id": "toolu_01C4D5E6F7G8H9I0J1K2L3M4",
  "content": "Here're the files and directories up to 2 levels deep in /memories, excluding hidden items and node_modules:\n4.0K\t/memories\n1.5K\t/memories/customer_service_guidelines.xml\n2.0K\t/memories/refund_policies.xml"
}
```

As the header states, that listing goes up to 2 levels deep and leaves out hidden items and `node_modules`. The first entry is the `/memories` directory itself.